**Two scaling problems, two server tools**

*Architecture review tomorrow. Problem A: far too many tools. Problem B: a partner's integration lives on a remote MCP server. What does Claude Platform offer?*

For A, the tool search tool lets Claude work with thousands of tools by discovering them and loading them on demand. For B, the MCP connector links the Messages API to remote Model Context Protocol (MCP) servers, and you don't need a separate MCP client. Both sit in the server tool group, which runs on Anthropic's infrastructure with no handler code in your application. In your review, neither tool discovery nor an MCP client has to appear as a component your team writes.